**I keep my JSON schema in a plain Python dict. Which argument takes it in current versions of Anthropic's Python SDK?**

Use `output_config`. Starting with v1.0 of the Anthropic Python SDK, a raw schema dictionary for structured outputs belongs there, and it reaches the Claude API as `output_config.format`, which needs no beta header.

Passing the dictionary as `output_format={...}` raises a `TypeError` in v1.0 and later, so older snippets written that way need to be changed. The restriction is specific to dictionaries. A Pydantic model given as `output_format=Model` to `parse()` or `stream()` still works unchanged, because the SDK sends it as `output_config`.